**One failure path instead of two**

Code that calls Claude Fable 5.1 and edits history can face two outcomes when thinking blocks fail the prefix check: a 400 error, or failing blocks that reach the model silently. Handling the default means covering both. Two approaches reduce this to one result. Going append-only, which means returning assistant turns unchanged, reusing the same `system` and `tools`, and adding updates as new final messages, stops the code from causing failures. The alternative is the beta setting `thinking.block_binding.prefix_mismatch_behavior`, which makes every failure a catchable 400 when each request carries `"error"`.